The skill-creator skill in anthropics/claude-plugins-official, which guides Claude through creating and improving skills, has a set of instructions specific to Claude.ai. They state that the core workflow there is the same as elsewhere: draft → test → review → improve → repeat. Some mechanics change, however, and the reason given is that Claude.ai doesn't have subagents, the separate agents that the main workflow spawns to run test cases in parallel.